You chatted with an agent on self-hosted Claude Managed Agents, waited a few minutes, and now `docker ps --filter label=cma-server.sandbox` shows no rows. Ask the agent to run `hostname` again, and rerun the listing during its reply. The new message launches a fresh container, which then shows up. The earlier one is gone because the Compose stack's sandbox container exits roughly one minute after the end of a turn.